`Google Cloud authentication failed` is a Claude Code error that can occur with Claude Models on Google Cloud (Anthropic managed). Begin with the same fix used for `Google Cloud credentials expired or invalid`: create Application Default Credentials again by running `gcloud auth application-default login` for a Google account, or use a new key with a service account key file. If the error stays, check four things: the project, the workspace ID, the IAM role of the account that runs Claude Code, and whether the `claude.googleapis.com` service is enabled.